**Removing a plugin for good in Claude Enterprise**

Removal through the Plugins API for Claude Enterprise is all or nothing: there is no way to drop one bad version, and deleting the plugin takes its whole version history and files with no undo. A successful call confirms with this object:

```json
{
  "type": "plugin_deleted",
  "plugin_id": "plugin_01Hq3vX8kZcN2mB7pR4tY9wL",
  "id": "plugin_01Hq3vX8kZcN2mB7pR4tY9wL"
}
```

The caller's Enterprise Admin API key must carry `write:plugins`. The operation is `DELETE /v1/organizations/plugins/{plugin_id}`, written in the Python SDK as `client.organization.plugins.delete("plugin_01Hq3vX8kZcN2mB7pR4tY9wL")`.